Porting an access-audit tool from Python to Go, a developer at a florist delivery network notices the original has no logic for fetching the next batch of results and wonders what to write in its place.

The Anthropic SDK was doing that work. When listing Workload Identity Federation (WIF) service accounts, federation issuers or federation rules, the SDKs fetch further pages on demand during iteration. In Python an ordinary loop is enough:

```python
client = anthropic.Anthropic()

issuers = client.organization.federation.issuers.list(limit=20)
for issuer in issuers:
    print(f"{issuer.id}: {issuer.name}")
```

The Go port uses `ListAutoPaging()`. The equivalents elsewhere are `for await` in TypeScript, `Paginate()` in C#, `autoPager()` in Java, `pagingEachItem()` in PHP, `auto_paging_each` in Ruby and `auto_pager()` in Rust. The `ant` CLI fetches further pages too. Here `limit` is the page size. All of these calls need an `org:admin` OAuth token.